**Does every 429 from the Claude API include `retry-after`?**

*My retry handler reads that header on each 429 and crashed when it was missing. I thought it was always there.*

It isn't always present. When the response includes `retry-after`, its value is the number of seconds to wait before you can retry the request, and retrying sooner might fail. Some 429 responses come without it.

One case never has it: the 429 returned for reaching your spend cap, the maximum your organization can spend on the API in a calendar month. Write your handler to check that the header exists before parsing it. Because other 429s may lack it as well, a missing header doesn't by itself prove that you've hit the spend cap.